An analyst tool at a retail chain answers questions such as "which stores missed their targets?" by having Claude call a lookup tool again and again. Priya, the engineer who owns it, sees slow answers and a token count much higher than she expected.

Programmatic tool calling, abbreviated PTC, is aimed at both symptoms. With PTC, Claude writes code that calls the tools programmatically, and that code runs in the code execution environment. The result is lower latency and lower token consumption. The Claude Cookbook covers the technique in the recipe "Programmatic tool calling (PTC)", dated November 2025 and listed under Tools at platform.claude.com/cookbook. For Priya's app, the change to study there is letting Claude write code that performs the store lookups.